Handing dbt and data warehouse tasks to a specialized command-line agent is the purpose of one plugin in the Claude marketplace. The agent that takes on those tasks is called altimate-code, and the plugin that routes them there is named Altimate Code. Its marketplace page is at claude.com/marketplace/plugins/altimate-code, where the description opens with the words "Delegates dbt and warehouse work to altimate-code".